Before boarding a flight, a technical writer set Claude Code to update hundreds of help pages on his company's documentation server, using an SSH session in Claude Desktop. On landing he finds that the task stopped partway. His instinct is to write the whole request out again somewhere new.

Claude Desktop lets him continue the task in place. He opens the task's session, then does one of two things: selects **Try again**, or sends a message in the task's conversation.

A task can stop or wait like this while Desktop is disconnected, for example when Claude Code's sign-in on the remote machine expires or when Claude needs an approval or an answer. If he continues from a terminal on the server instead, he must not run `claude --resume` for the conversation while its Claude Code process is still running.